Consultant Adaeze runs Python scripts for several client companies from one laptop. She keeps a sticky note of which setup belongs to which company, and she would rather have every script fetch the company's own record at startup so she can look at it before anything else runs.

The Anthropic Python SDK has a beta call for fetching the organization record. It needs no identifier at all:

```python
org = client.beta.organization.retrieve()
```

Here `client` is her SDK client. The method `client.beta.organization.retrieve()` takes no arguments, so there is no organization ID for Adaeze to store or look up. It issues GET /v1/organizations/me, a path that ends in `me` where many other `retrieve` paths carry an ID, and it hands back a `BetaOrganization` object that her script can print in its first step.